Something is off in a museum audio-guide backend, and its engineer wants to rule out her own wrapper code by sending Claude the barest possible HTTP request. A cURL call to the Messages API does that. The endpoint is `https://api.anthropic.com/v1/messages`:

```bash
curl https://api.anthropic.com/v1/messages \
  -H "Authorization: Bearer $(ant auth print-credentials --access-token)" \
  -H "anthropic-version: 2026-10-21" \
  -H "content-type: application/json" \
  -d '{
    "model": "claude-opus-5-6",
    "max_tokens": 1024,
    "messages": [{"role": "user", "content": "Describe a Roman oil lamp"}]
  }'
```

The request carries three headers. `Authorization` holds a bearer token, filled in by `ant auth print-credentials --access-token`, a command of Anthropic's `ant` CLI. `anthropic-version` is set to `2026-10-21`, and `content-type` is `application/json`. In the JSON body, `model` names the model (`claude-opus-5-6` is Claude Opus 5.6), `max_tokens` sets the token limit, and `messages` lists the turns, each with a `role` and `content`.